**I log `input_tokens` to track prompt size. Will that number drop between the first and second call once my system message is cached?**

Not because of the cache. Take a Claude Messages API request with `cache_control` on the last system block and one user message. There, `input_tokens` counts only the user message, on the first request and on later ones alike. The system message moves between two other `usage` fields:

| Field | First request | Later requests within the cache lifetime |
|---|---|---|
| `input_tokens` | User message only | User message only |
| `cache_creation_input_tokens` | Entire system message | 0 |
| `cache_read_input_tokens` | 0 | Entire system message |

Log all three fields, since `input_tokens` alone leaves out the cached system message.